**Why an unsandboxed command can run without your handler being called**

In the TypeScript Agent SDK, a command can run outside the sandbox, with full system access, even though the application's own approval code never saw it. Consider a configuration with `allowUnsandboxedCommands` enabled and an allow rule such as `Bash(curl *)`. The model requests a `curl` command with `dangerouslyDisableSandbox: true` in the tool input, Claude Code evaluates permissions, and the rule approves the command. The callback is skipped in that case, which is one example of requests that bypass it. The callback in question is `canUseTool`, and its checks cover only the unsandboxed requests that it receives.